Priya builds software for a travel agency. Her application sends Claude a single enormous instruction through the Claude API: read a customer's wishes, choose destinations, plan each day and write a friendly brochure. She wants a more orderly way to get the whole job done.

The pattern that fits is a chaining workflow. Chaining breaks a large, complex task into smaller subtasks that run in sequence, so Claude is never asked to do everything at once. Each step is narrow and builds on the one before it. Priya splits her job into four requests. The first pulls out the customer's wishes, the second picks destinations from those wishes, the third plans the days around those destinations, and the fourth writes the brochure from the finished plan.